A developer moving a podcast-summary tool to AWS finds that most requests succeed, while one endpoint is always refused. He keeps widening the IAM policy, all the way to `aws-external-anthropic:*`, and nothing changes.

Claude Platform on AWS serves only the routes that are mapped to an AWS IAM action. For example, `POST /v1/messages` maps to `CreateInference` and `POST /v1/files` maps to `CreateFile`. A public Claude API route with no such mapping is not available on this platform, and the gateway denies requests to it.

His first check is whether the exact method and path have an IAM action on Claude Platform on AWS. If they do, he grants that action. If they do not, the refusal comes from the route being unavailable, so the tool has to work without that call on this platform.